CMEK keys added before December 10, 2026 come with a search caveat on Claude Enterprise. If your organization set up its customer-managed encryption key (CMEK) ahead of that date, content added from key setup until December 10, 2026 might not appear in search. The gap isn't certain for every item. Affected content might remain missing until the next time it's updated.